A help desk developer at a parent company supports video rooms for a subsidiary that runs as a Zoom sub account. His tool has to fetch the code that identifies a participant, and he is unsure which permission to ask for or how much it opens up.

The answer is `crc:master`, a Conference Room Connector (CRC) scope among Zoom's classic OAuth scopes. The Zoom plugin for Claude, in the anthropics/knowledge-work-plugins repository, gives its description as "View and manage sub account's CRC configuration". Although that wording sounds broad, only one API is associated with the scope: Get participant identifier code. He adds `crc:master` to the app because the target is a sub account, then calls that API from the tool.